**Authenticating a vault credential request with gcloud**

The bearer value in this request is produced on the spot by the `gcloud` command line tool, and no Anthropic API key appears. It creates a Managed Agents vault credential (beta) on Google Cloud (Anthropic managed), and the token it sends is an access token from Google application default credentials.

```bash
curl https://claude.googleapis.com/v1/projects/$ANTHROPIC_GOOGLE_CLOUD_PROJECT/locations/global/workspaces/$ANTHROPIC_GOOGLE_CLOUD_WORKSPACE_ID/invoke/v1/vaults/$VAULT_ID/credentials \
    -H 'Content-Type: application/json' \
    -H 'anthropic-version: 2026-10-21' \
    -H 'anthropic-beta: managed-agents-2026-04-01' \
    -H "Authorization: Bearer $(gcloud auth application-default print-access-token)" \
    -d '{"auth": {"token": "bearer_exampletoken", "mcp_server_url": "https://example-server.modelcontextprotocol.io/sse", "type": "static_bearer"}}'
```